In-product surveys in Claude Enterprise tell admins what people use Claude for, what it is worth to them, and where they are stuck. A survey is created at Analytics > Surveys > New survey. Primary Owners, Owners, Admins and custom roles with Analytics view access can create them and see the results. Organizations that use customer-managed encryption keys (CMEK) don't have surveys available yet.